# Choosing which MCP tools to expose: all, allowlist, denylist or mixed

With the MCP connector (beta) in the Claude Messages API, each remote Model Context Protocol (MCP) server listed in `mcp_servers` is paired with an `mcp_toolset` entry in `tools`. That entry decides which tools are enabled. Four patterns are common, shown here for a server named `google-calendar-mcp`.

**Every tool, with default settings.** Send only the required fields: `{"type": "mcp_toolset", "mcp_server_name": "google-calendar-mcp"}`.

**A few named tools (allowlist).** Turn everything off in `default_config`, which applies to the whole set, and switch the chosen tools on in `configs`, which holds per-tool overrides. Add these fields to the toolset:

```json
"default_config": {"enabled": false},
"configs": {
  "search_events": {"enabled": true},
  "create_event": {"enabled": true}
}
```

**Everything except a few tools (denylist).** Tools stay enabled by default, and only the unwanted ones are listed. Denylisting write or destructive tools is the recommended approach for a read-only assistant, or when a person should confirm before state changes.

```json
"configs": {
  "delete_all_events": {"enabled": false},
  "share_calendar_publicly": {"enabled": false}
}
```

**A few tools that need different settings (mixed).** An allowlist can carry `defer_loading`, which withholds a tool's description from the model initially and is used with the tool search tool.

```json
"default_config": {"enabled": false, "defer_loading": true},
"configs": {
  "search_events": {"enabled": true, "defer_loading": false},
  "list_events": {"enabled": true}
}
```

Here `search_events` is on and not deferred, `list_events` is on and takes `defer_loading: true` from the default, and every remaining tool is off.